**Last month I turned effort down on Claude Sonnet 5.5 to save money. Now the answers are too weak. Time to move to a bigger model?**

Restore the effort first. When quality isn't good enough and you previously lowered effort, the first step is to put it back. Moving to the next tier up, Claude Opus 5.5 in your case, is the step for when quality falls short and effort wasn't lowered. Try that model at its default effort.

Lowering effort was a reasonable experiment. When costs are too high and quality is fine, trying lower effort on the model you already use is the recommended move. Effort is a tradeoff lever, though: it exchanges cost for intelligence, so check quality on your own workload after each change.